**Drafting policies, answering wage questions and revising a handbook**

To see how proposed changes differ from the current handbook, and how they affect state supplements, a team uses the handbook-updates skill. A wage/hour or general employment question gets a jurisdiction-aware answer from `/employment-legal:wage-hour-qa [question]`. A new policy on a given subject, with state supplements added where they are needed, comes from `/employment-legal:policy-drafting [topic]`. Anthropic provides these skills in the Employment Counsel Plugin, `employment-legal`, within anthropics/claude-for-legal on GitHub.